Prepaid credits are not how usage gets paid for once a workload moves from an existing Anthropic organization to Claude Platform on AWS. Charges arrive by way of AWS Marketplace, while the Claude Console is the place to configure spend limits. The unit that the usage is billed in is called the Claude Consumption Unit.